**Checking a Claude Sonnet 5.6 bill by hand**

*3M input tokens, 400K output tokens, no caching. What's the total on Sonnet 5.6, and what other rates exist?*

The total is $10. Claude Sonnet 5.6 charges $2 per million tokens (MTok) of input, which makes $6, and $10 per MTok of output, which makes $4. Sent through the Batch API, the same traffic would cost $5, because batches take 50% off input and output.

Three more rates apply once you use prompt caching:

| Item | Price per MTok |
| :-- | :-- |
| 5-minute cache write | $2.50 |
| 1-hour cache write | $4 |
| Cache read | $0.10 |

These figures belong to Claude Sonnet 5.6, and the cache read price in particular differs by model.